Every quarter, a developer at a pharmaceutical distributor copies add-on names out of claude.ai into a spreadsheet, emails teams about which release they run, and uploads fixes by hand. The company is on a Claude Enterprise plan, so the Plugins API can replace most of that routine. With it, the developer can inventory the organization's plugins, publish plugins and new versions from a pipeline, choose the version members are served, control who can use each plugin, download plugin files for review, and check a Git marketplace before connecting it.

Eligibility needs checking first. Only Claude Enterprise organizations can use the Plugins API. A Claude Platform (Claude Console) organization cannot, and neither can an organization that has HIPAA readiness enabled. Calls go to paths under `/v1/organizations/plugins` and `/v1/organizations/plugin_marketplaces` with an Enterprise Admin API key.